Copied from a DNS record, the address of a tile showroom's sample-ordering MCP server has an "ñ" in its hostname and a dot at the end. The developer wants an unattended agent to call that server with no stored secret.

Workload authorization grants in Claude Managed Agents (beta, by request) fit that goal, since the agent authenticates as itself. This address, however, breaks two rules for the `mcp_server_url` field of a `wag` credential. The field takes the server's `https` URL as declared on the agent, and it must meet these conditions:

- The hostname is public and ASCII.
- The hostname has no trailing dot.
- The port is the default one.
- The URL holds no username or password.

Routing through an MCP tunnel doesn't help, because the URL can't point to one. An address shaped like `https://mcp.example.com/mcp` meets the format.